A malformed-ID test shows whether a code path delivers the user profile ID, the `uprof_` value that attributes Claude API requests to an end customer. Send one request with a malformed ID, such as `not-a-profile`, and the same request with a real ID. If the first returns a `400` and the second succeeds, the API reads the ID on that path. If the first succeeds, the API doesn't read it there.